Only five Claude models limit retained reasoning to the current turn by default. Four of them apply where a platform still serves them, namely Claude Opus 4, Claude Opus 4.1, Claude Sonnet 4 and Claude Sonnet 4.5. The fifth is Claude Haiku 4.5. The Haiku name alone does not settle the question, because Claude Haiku 5.5 has the opposite default and retains thinking blocks from every earlier turn.